# Decision Guide: Prepaid Credits or Monthly Invoicing for the Claude API

Usage of the Claude API, the playground and Claude Code through a Claude Console account is paid for either with prepaid usage credits, which is what most organizations use, or through monthly invoicing, which requires an invoicing arrangement.

| Question | Prepaid credits | Monthly invoicing |
|---|---|---|
| When do you pay? | Before usage | In arrears, after usage |
| Who uses it? | Most organizations | Organizations with an arrangement set up through Anthropic's Sales team |
| What does the Billing page show? | Available credit balance and credit usage | Charges for the current billing period |

The Billing page is at platform.claude.com/spending/billing in both cases.

## If you stay on prepaid credits

Size each purchase to what you expect to spend, because Anthropic's Credit Terms govern purchased credits. They expire one year from the purchase date, that date cannot be extended, and no credit purchase is refundable. Credits that have lapsed are listed in the Invoice history on the Billing page.

## If you need to be billed afterward

Contact the Sales team to set up monthly invoicing. Anthropic then adds together your API calls, your Console usage and any other services associated with the account, and prices the total at standard pay-as-you-go rates. Stripe sends the invoice at the end of each calendar month, and you pay it by entering your payment details in Stripe.

## If you need more than a billing change

Requests for custom rate limits or hands-on support also go to the Sales team.